# How to keep designs and slide decks out of a Claude Desktop on 3P import

In Claude Desktop on third-party (3P), the `claudeAiImport` settings `enabled` (import) and `exportEnabled` (export) apply to designs and slide decks once a user's app updates to 18.19841.0 or later. Use these steps to block designs, decks, or both on the importing device.

1. **Check whether they can arrive at all.** After a user confirms that an export file is their own, designs and decks are imported only if `artifactsEnabled` is `true`, and they appear under **Artifacts**. While tasks are turned off, they're imported only if Chat is on or users can run Code sessions on the device.
2. **Set the key explicitly.** Give `artifactsDesignEnabled` the value `false` to block designs, and give `artifactsSlidesEnabled` the value `false` to block decks. An omitted key blocks nothing.
3. **In the Enterprise Admin Console, look for Default.** A **Design** or **Slides** switch whose row shows **Default** sets no key, so it lets those items through. Turn the switch on, turn it off, and click **Save changes**. The key is then `false`.
4. **Handle exports separately.** These keys don't keep designs or decks out of an export file. An export includes them even while `artifactsEnabled`, `artifactsDesignEnabled`, or `artifactsSlidesEnabled` is off. To stop exports, turn off `exportEnabled`.

For each design or deck, an export holds the files of up to five saves and its uploads, which can include content that the user has since removed. It also holds the contents of the design's or deck's own database, where a script in it can store data. Comments on designs and decks are left out.